Two environments of a comic-book cataloging service run the same Claude Haiku 4.5 workload, yet the Google Cloud invoice is higher for one. The cheaper environment uses `"global"` as its region value, and the other uses `"us-east5"`.

Endpoint type affects price on Claude Models on Google Cloud (Google managed). For Claude 4.5 and later models, multi-region endpoints (`"us"`, `"eu"`) and regional endpoints (a named region) cost 10 percent more than the global endpoint. On regional endpoints, that premium reflects the infrastructure cost of dedicated regional capacity. Switching to `"us"` would keep the premium; switching to `"global"` removes it.

The move doesn't affect how the service pays, because all three endpoint types accept pay-as-you-go traffic. Provisioned throughput is a separate question. To see which endpoint types offer it for a given model, the developer opens that model's page from Google Cloud's "Anthropic's Claude on Google Cloud models" page.